# How to read streaming and truncation guidance when you use structured outputs on Claude 5.5 or earlier

Anthropic's documentation for structured outputs, the Claude API feature that constrains output to a JSON schema, contains material written only for models later than Claude 5.5. Developers on Claude Mythos Preview, or on any model with a version number of 5.5 or lower such as Claude Opus 5.5, can sort it with these steps.

1. **Set aside the dedicated streaming page.** Streaming structured outputs describes later models only. On Claude 5.5 and earlier, structured outputs stream in smaller pieces than they do on later models.
2. **Skip the streaming material on strict tools.** Strict tools are those marked `strict: true`. The notes on their inputs in Streaming messages and in Fine-grained tool streaming cover later models. So do two parts of Strict tool use, "Streaming strict tool calls" and "When a call doesn't match." The warning on that page about when to run tool calls is different, because it holds for every model.
3. **Filter the truncation entry.** "The JSON is cut off" has three notes that don't describe Claude Opus 5.5 or its group: the one on leaving room for twice the output, the one on output that the response doesn't return, and the one on stopping before the limit.
4. **Ignore one note on the main page.** The remark in Structured outputs about citations with web search is about models later than Claude 5.5.